Marta curates Claude Code plugins for a university research group and wants to rank outside submissions by test score. One submission, written by a student she has never met, earns a perfect result, and she is ready to put it first.

The scores come from `claude plugin eval` (Claude Code v2.1.269 or later), where graders, the pass/fail checks on what Claude produced, decide each case. Marta should treat those scores as advisory whenever someone else wrote any part of the plugin. The same applies when she starts the plugin's real MCP servers.

The reason lies in where that code executes. Hooks and servers run outside the agent's sandbox, so they could modify the files the graders read. A perfect score on the student's plugin is one input to her ranking, and it can't prove that the plugin earned the result.